**Choosing which agent gets archived**

The Claude API learns which Managed Agents agent to archive from the URL of the request. The caller places the agent's unique identifier, a string such as `agent_011CZkYpogX7uDKUyvBTophP`, between `/v1/agents/` and `/archive`, then sends a POST. In the beta Archive Agent endpoint, that segment of the path is the parameter named `agent_id`, and it is the only path parameter that the endpoint takes.